"Always ask," a per-tool connector permission rolling out gradually on paid Claude plans, makes Claude pause before using the tool until you either choose "Allow once" or decline. It interacts with Auto mode, the mode in which an automated check reviews actions before they run. For a tool set to "Always ask," your answer replaces that check. Review each request before allowing it, because Auto mode's check is not examining that tool's action in your place.